**Why not save the response as soon as it arrives?**

Saving early would open a gap. If a Claude Messages API response with a `wait` call went into `messages` immediately, and the program then failed while holding that call, the history would contain a tool call with no result. Anthropic's Python example for async tools closes the gap through ordering: hold first, build a result for every call, and store last. Only then do `add_response(response.content)` and `add_results([*first_results, *late_results])` execute, the first storing the response and the second storing its answers.